A threshold in the system prompt helps a Claude Managed Agents (beta) agent reserve workflow runs (background jobs of many agents, unavailable on Amazon Bedrock) for tasks that need them, since every agent in a run uses tokens. The contract-review agent draws it this way:

```text
You review contracts. When you're asked to review more than a few contracts, start a workflow run that reads them in parallel and combines the findings. Review one or two contracts yourself, without a run.
```

Create the session as you would for any agent, then describe the work in a `user.message`, where you can also request a run.